A volunteer who organizes a neighborhood festival had Claude write a one-page schedule. She wants to keep the page somewhere, let the other organizers see it, collect their comments and then update it.

The Folder plugin in the Claude Marketplace includes a skill for this, `folder-artifacts`. It covers publishing a page that Claude wrote to Folder as an artifact, which is the plugin's term for such a published page. The same skill covers sharing the artifact, reading the notes people leave on it, and changing it with a new version.

The skill is meant for when a person asks to publish, keep or share a page Claude made. The volunteer would ask Claude to publish the schedule to Folder and share it. Later she would ask for the notes the organizers left and request a new version with their changes.